`/claude/billing/link` is the path that Anthropic's sample puts in the `href` of the Claude Linked billing button, part of Claude Platform OAuth (beta). The attribute points to the route on the application's own back end that starts the approval for Linked billing.

```html
<a class="claude-button" href="/claude/billing/link">
  <!-- inline Claude logo SVG omitted here -->
  Link your Claude organization
</a>
```

A developer supplies the path of their own approval route. Behavior can change during the beta.